**Decision guide: does a job fit the Claude code execution sandbox?**

The Claude API's code execution tool runs Claude's commands in a secure container. Five questions show whether a task suits it.

**Does it fit the machine?** The container is Linux-based, on x86_64 (AMD64), and runs Python 3.11. It offers 1 CPU, 5 GiB of RAM and 5 GiB of workspace storage.

**Does it need the network?** Internet access is fully disabled and outbound requests are not allowed. A script that calls an outside service can't reach it from here.

**Are the libraries already there?** With no network, Claude can't download or install packages at runtime, so the pre-installed set is what you have. For data science that means pandas, numpy, scipy, scikit-learn and statsmodels. Charts use matplotlib or seaborn, math uses sympy and mpmath, and the utilities are tqdm, python-dateutil, pytz and joblib. Command-line tools include unzip, unrar, 7zip, bc, rg (ripgrep), fd and sqlite.

**Will each step finish in time?** A tool call that passes the maximum execution time returns `execution_time_exceeded`. When programmatic tool calling is in use (added in `code_execution_20260120`, unavailable on Claude Haiku 4.5), every REPL cell is additionally capped at 90 seconds of wall-clock time.

**Does it need to touch anything outside the sandbox?** The container is completely isolated from the host system and from other containers. File access stops at the workspace directory, and the container is scoped to the request's workspace, in the same way as the Files API.